An hour ago, Chidi left Claude Code migrating a database schema in the background. He has since opened a new terminal window and wants to bring that running job up right there.

The command `claude attach <id|name>` attaches to a Claude Code background session in the current terminal. With the session's ID, he runs:

```bash
claude attach 7c5dcf5d
```

IDs are hard to remember, so Chidi may prefer the session's name. Passing part of a running session's name in place of the ID requires Claude Code v2.1.290 or later. If his running session is named `schema-migration`, this works on those versions:

```bash
claude attach schema
```

On versions before v2.1.290, partial names are not available, and he uses the ID.